**Q: If the joined data and the raw export give different counts, I figured the claude-for-manufacturing skills just go with the consolidated number. Right?**

No. Where the consolidated dataset (the joined file from the `data-consolidate` skill) and a raw export disagree on a count, the plugin's contract tells a skill to say so rather than choose. The skill reports both numbers, names which came from which, and lets the plant say which system is right. A discrepancy between the joined view and the raw rows is treated as a finding about the export, not a number to pick between. Citing the plugin's shared file `absent-is-not-zero.md`, the contract calls quietly resolving the difference the failure mode, because "a supervisor reading one number never learns there were two."